Hannah, a research engineer at a weather-data startup, finished installing the `mcp-server-dev` agent skills a minute ago. Now she is staring at an empty prompt in her coding agent, unsure whether some special command is required to get a Model Context Protocol (MCP) server under way.

A plain request is enough. The plugin's entry skill, `build-mcp-server`, triggers on natural-language requests, so Hannah can type something like "Help me build an MCP server for our forecast API" and the build begins. If she prefers to be explicit, she can invoke `build-mcp-server` directly, using the skill-invocation syntax of the agent she works in. In both cases the skills have to be installed first, and the skill opens with a short discovery phase of questions before it writes any code.